**How do I fetch a single plugin by ID in the Claude Enterprise Plugins API? Python.**

Call `GET /v1/organizations/plugins/{plugin_id}`, which returns that one plugin. The request needs an Enterprise Admin API key with the `read:plugins` scope. In the Anthropic Python SDK, the method is `retrieve`, and it takes the plugin ID as its argument:

```python
client = anthropic.Anthropic()

plugin = client.organization.plugins.retrieve("plugin_01Hq3vX8kZcN2mB7pR4tY9wL")

print(f"id: {plugin.id}")
print(f"name: {plugin.name}")
```

The Plugins API is open to Claude Enterprise organizations only. Claude Platform (Claude Console) organizations and organizations with HIPAA readiness enabled cannot use it.